**`otlp_headers`**

`otlp_headers` is a Claude Office add-in manifest key that supplies authentication headers for the customer's OpenTelemetry collector, the one named by `otlp_endpoint`. It uses the same format as the standard `OTEL_EXPORTER_OTLP_HEADERS` variable:

```
key1=value1,key2=value2
```

The value must be URL-encoded in the manifest. This key is among those that the `claude-for-msft-365-install` plugin's manifest build accepts for telemetry.